Asking a model in its system prompt to seek advice does not always change much. Anthropic tried its suggested wording with Claude Sonnet 5.5 on 20 SWE-bench Pro problems and saw no clear difference. A developer who adds that kind of prompt should therefore take numbers both before and after, on the tasks the agent really handles. The number to track is the consult rate: how often the executor model calls the stronger model through the advisor tool, a beta feature of the Claude API.